Handing the model a brand-new tool partway through a Claude API conversation takes its complete description, while taking a tool away takes only a reference to it. With the beta header `inline-tools-2026-09-15`, both actions travel in an appended `role: "system"` message. For the first, write the same name, description and `input_schema` that a `tools` entry would have, and nest them under `definition` in this wrapper:

```json
{
  "type": "tool_definition",
  "definition": {
    "name": "convert_units",
    "description": "Convert a length between metres and feet.",
    "input_schema": {
      "type": "object",
      "properties": {"value": {"type": "number"}}
    }
  }
}
```

That wrapper is the `tool` value of a `tool_addition` block. The block for withdrawal is `tool_removal`.